A recruiter, Mei, hears from a friend at another company that Claude can now work on websites from the desktop app. She opens her own copy, looks for somewhere to log in to her job boards, and finds nothing.

One explanation is the default setting. In Claude Desktop on third-party (3P), which sends model inference through a provider the organization configures, the built-in browser is off by default. Anthropic's Claude changelog said so when it announced the feature on Sep 17, 2026. Once the browser is on, it adds a Browser pane, and that pane is where people sign in to sites.

Mei should ask her admin to enable it. The admin sets `builtinBrowserEnabled` to `true` in the managed configuration and restarts Claude Desktop, or turns it on from the Enterprise Admin Console if the app is managed there.